**Why does Claude need screenshots for computer use?**

Screenshots are what Claude works from when it operates an interface. In computer use, a beta feature currently available only to commercial customers on the Anthropic API, images of the computer's display are processed and collected when a user prompts it. Claude uses those screenshots to interpret the interface and to interact with it, which involves moving a cursor, clicking and inputting text the way a person would. Besides the screenshots, the user's Inputs and Outputs are processed, and Anthropic will not gather any additional data from the computer interface.